An administrator at a publishing house is about to remove an old Opus model and worries about editors' unfinished work.

Claude Desktop on third-party (3P) 20.10192.0 or later handles this. When a chat, task, scheduled task, project, or Code session uses a model that is gone from the configured list, it moves to a model in the same family, of equal or newer version. The entry marked `isFamilyDefault` wins; otherwise the newest does. With no such model listed, or with `alwaysStartWithDefaultModel` set to `true`, work moves to the default model instead. One exception exists from version 20.24353.0: a project chat's thread tries the model saved in the project's settings first, even when `alwaysStartWithDefaultModel` is `true`.

To keep editors on Opus, the administrator lists a newer Opus model in `inferenceModels` and leaves `alwaysStartWithDefaultModel` unset.